Customer reviews at a camping-gear marketplace often begin with a mention, such as "@trailcrew loved this tent". A developer's batch script drops each review into a JSON body and hands it to Anthropic's `ant` CLI on stdin.

Inside a stdin body, `ant` treats a string that starts with `@` as an `@file` reference and replaces it with the contents of the local file it names. A reviewer who types `@./prompt.txt` as the whole review would make `ant` send that file from the developer's machine.

Any text the developer doesn't control therefore needs its leading `@` escaped before it enters the body. In JSON the escape is `\\@`:

```json
{"role": "user", "content": "\\@trailcrew loved this tent"}
```

The script applies this to every string in the body that can carry reviewer text, before `ant` runs.